**Symptom table for Linked billing operators**

Use this table when an OAuth app for Linked billing misbehaves. Linked billing is in beta on Claude Platform and lets customers pay for Claude API usage in your product through their own Claude organization. The *operator* is the service account as which your back end bills, the *code exchange* is the last linking step that trades a one-time code for a connection, and `auth.claude.com` is Anthropic's authorization server.

| Symptom | Cause to check | What to know |
| --- | --- | --- |
| The code exchange returns `unauthorized_client` | The app has no default workspace | Every new app needs one, including apps that never use customers' access tokens. |
| You fixed the workspace and still hold the refused code | None; that refusal leaves the code unused | Send the same code again within its 5 minutes. |
| A Console setting seems ignored right after saving | The change hasn't reached `auth.claude.com` | This can take a few minutes, so wait after your last change before linking anyone. |
| Customers' OAuth tokens no longer bill | The operator was changed to another service account | A change stops those tokens from billing. |
| Nothing bills as your app at all | The operator was archived | An archive stops all billing as the app. |
| Early customers have no refresh token | **Offline access** was turned on after they linked | Each must approve again, without being unlinked first. |

The last row is avoidable. If you will need refresh tokens, turn on **Offline access**, which lets the app ask for the `offline_access` scope, before any customer links.